**Client recommendations for MCP completion**

Completion in the Model Context Protocol (MCP) has three recommendations for clients, the side that sends `completion/complete` requests to get argument suggestions. A client SHOULD debounce rapid completion requests, meaning it holds back requests during fast input instead of sending every one. It SHOULD cache completion results where appropriate. It SHOULD also handle missing or partial results gracefully.